**Harness configuration in Claude agentic search evaluations**

Harness configuration means the Messages API parameters set by the code that drives Claude through an agentic loop of calling the model, handling tool use, and calling again. A handful of these parameters make no difference in a short conversation. They become critical once an agent runs 30+ tool calls across hundreds of thousands of tokens. The Claude Cookbook notebook of June 25, 2026 names harness configuration as a common reason why third-party evaluations of Claude's agentic search come in below the published DeepSearchQA and BrowseComp results.